**Q: Python Agent SDK app. What gets inspected when the Agent SDK Development Plugin verifies it?**

The plugin's `agent-sdk-verifier-py` agent, which verifies Python Claude Agent SDK applications for correct setup and best practices, looks at seven areas:

- SDK installation and version
- Python environment setup, meaning `requirements.txt` and `pyproject.toml`
- Correct SDK usage and patterns
- Agent initialization and configuration
- Environment and security, covering `.env` and API keys
- Error handling and functionality
- Documentation completeness

So the review reaches past the application code to dependency files, the handling of API keys, and the project's documentation.